Mapping fields in an ETL tool, an analyst-developer at a coffee roastery chain needs to know where the list of Claude events sits in the response and which values identify the person involved.

A Compliance API Activity Feed response has four top-level fields: `data`, `has_more`, `first_id`, and `last_id`. In this single-item sample, `first_id` and `last_id` hold the same value.

```json
{
  "data": [
    {
      "id": "activity_01DeFgHjKmNpQrStUvWxYzAb",
      "created_at": "2026-04-10T08:09:10Z",
      "organization_id": "org_01Wv6QeBcDfGhJkLmNpQrSt8",
      "organization_uuid": "abcdef01-2345-6789-abcd-ef0123456789",
      "actor": {
        "type": "user_actor",
        "email_address": "user@example.com",
        "user_id": "user_01TuVwXyZaBcDeFgH2JkLmN4",
        "ip_address": "192.0.2.34",
        "user_agent": "Mozilla/5.0..."
      },
      "type": "claude_chat_created",
      "claude_chat_id": "claude_chat_01CdEfGhJkMnPqRsTuVwXyZa",
      "claude_project_id": "claude_proj_01KGp4eZNug9ri4kE35RSppq"
    }
  ],
  "has_more": true,
  "first_id": "activity_01DeFgHjKmNpQrStUvWxYzAb",
  "last_id": "activity_01DeFgHjKmNpQrStUvWxYzAb"
}
```

The rows to load are in `data`. This `claude_chat_created` activity names its organization twice, as `organization_id` (an `org_...` value) and as `organization_uuid`. Its actor has type `user_actor` and is described by `email_address`, `user_id`, `ip_address`, and `user_agent`.